**Q: I noticed `poll_status` comes back null for our issuer that uses inline keys. I'm guessing that's normal, but can someone confirm?**

That is normal. In the `anthropic_federation_issuers` data source of the Anthropic Terraform provider, `poll_status` gives the live state of Anthropic's JWKS (JSON Web Key Set) polling for an issuer. Inline-key issuers have no polling, so the attribute is typically null for them.

It is also typically null when poll status is temporarily unavailable or when polling has not started yet. Otherwise, `poll_status` is populated on both single-issuer retrieval and list responses, and that includes archived issuers.